`ReadAsStream()` reads the content of a binary response in the Anthropic C# SDK as a stream. A binary response is an `HttpResponse`, the type returned by methods such as `client.Files.Download`. Once you hold the content stream, the .NET `CopyToAsync` method copies it to a file or to any other `Stream`.

```csharp
using System.IO;
using Anthropic;
using Anthropic.Models.Files;

AnthropicClient client = new();

FileDownloadParams parameters = new() { FileID = "file_011CNha8iCJcU1wXNR6q4V8w" };
var path = "/home/user/documents/report.pdf";

using var response = await client.Files.Download(parameters);
using var contentStream = await response.ReadAsStream();
using var fileStream = File.Open(path, FileMode.Create);
await contentStream.CopyToAsync(fileStream);
```